**Worked example: tidying up after a business trip with the Light connector**

Suppose an employee's company uses Light, a finance platform, and the employee has connected the Light connector from the Claude marketplace. The trip left some charges on a company card and one taxi fare paid out of pocket. Each request below matches a capability that Light's listing names.

1. *"What does our company policy say about taxi fares?"* The connector lets Claude answer questions from the user's company policy, and its tools include `query_policy`.

2. *"Find last week's transactions on my card."* Looking up cards and card transactions is a listed capability. The tool list contains `get_card_details` and `get_card_transaction_details`.

3. *"Edit the draft transaction for the hotel."* The listing describes editing for draft transactions specifically, and the tool name `modify_draft_card_transactions` carries the same word. A further card tool is `attach_card_transaction_receipt`.

4. *"Draft an expense for the taxi fare and submit it for reimbursement."* Claude can be asked to do both steps, drafting and submitting. Related tools are `get_draft_expenses`, `get_reimbursement_profile` and `get_reimbursement_status`.

5. *"How does reimbursement work in Light?"* Besides company policy, Claude can answer from Light help articles. The tools `get_help_articles` and `read_help_article` are on the list.

One condition covers all five requests. According to the listing, Claude works with the employee's Light data on the employee's behalf, scoped to that employee's account and permissions.